The Smarter Drafter MCP, which connects Claude to a firm's document automation engine for drafting legal documents, provides six tools. Its Claude marketplace listing names them in this order:

```
create_submission
get_fields_by_form
get_submission_generated_documents_url
search_forms
submit_submission
update_submission_answer
```

These tools belong to the Smarter Drafter plugin, which drafts client-ready legal documents from a firm's approved templates inside Claude.